A wedding-venue planner's availability checker is moving from hand-written requests to an agent configured in the Claude Console. The developer's migration list includes "carry over the dated header," meaning the `mcp-client-2026-11-21` value that the old code sent to reach the venue's private calendar server.

That server is exposed with MCP tunnels on Claude Platform, a research preview connecting a workspace to private Model Context Protocol (MCP) servers. Two APIs support tunnels, the Messages API and Claude Managed Agents, but the required headers `mcp-client-2026-11-21`, `mcp-client-2026-09-15` and `mcp-client-2025-11-20` are listed for the Messages API alone. None of them is listed for Managed Agents.

In the Console, the steps are different: create a session on the Sessions page, select **Create new agent**, pick the tunnel under **MCP servers**, and fill in **Subdomain** and **Path**. The tunnel appears if it is in the session's workspace and has an active certificate.